# Runbook: containing a suspected fault at auth.claude.com

This runbook is for services that refresh customer OAuth tokens in Linked billing, part of the Claude Platform OAuth beta. Start it when a lost network connection, a `5xx` response or a timeout has forced you to stop refreshing a customer. Such failures can signal a fault at `auth.claude.com`, and continuing through your customer list could cost more connections.

First classify any timeout. A connect timeout, like any failure to reach the server, means the refresh token never left, so it can be sent later. A read timeout means no answer came in time and the refresh might still be running. Never resend that token; stop refreshing the customer and link them again. The same applies to a lost answer that can't be recovered.

Then contain the fault:

1. Pause refreshes for all other customers.
2. Refresh a single customer as a test.
3. If new tokens come back, resume everyone else.
4. If the test gets `invalid_grant`, pick a different customer and test again.
5. On any other result, stay paused and handle that failure according to its type.

An `invalid_grant` gives no reason in the response, and it means you stop refreshing that customer. Before relinking, check whether their organization is suspended and whether all customers got the error simultaneously, which suggests a cause on your side such as an archived workspace. Relinking is the fix for an expired or used token, an ended connection, or a connection whose workspace was archived.

Anthropic's full refresh sample doesn't implement this pause. You build it, and it has to take effect on every replica. You also provide a lock shared across replicas, the wait-and-resend logic for `429` responses and `503` refusals, and the `load_tokens()` and `save_tokens()` functions for your secret store.